# A garage app where some questions come with a photo

Mechanics at a repair garage use a Rust app to ask Claude about faults. Most questions are a typed sentence, but some include a picture of the part and the service manual. The developer began writing a second function for the illustrated case, then hit type mismatches when he listed a picture and text in one array.

In the Anthropic Rust SDK (beta), `MessageParam::user()` covers both. A plain string is enough for text:

```rust
let question = MessageParam::user("What causes a squeal at cold start?");
```

For mixed content it takes an array of blocks. `ImageBlockParam` and `DocumentBlockParam` values are followed by `.into()`, while `ContentBlockParam::text(...)` goes in as it is:

```rust
let question = MessageParam::user([
    ImageBlockParam::from_url("https://example.com/photo.jpg").into(),
    DocumentBlockParam::from_file_id("file_abc123").into(),
    ContentBlockParam::text("Is this belt worn past the manual's limit?"),
]);
```

Either form becomes one user message for the Claude API.